**Someone in code review wrote "watch out for context rot" on my Claude prompt builder. What does that mean?**

Context rot is the name for accuracy and recall degrading as the number of tokens in the context window grows. Your reviewer is warning that fitting within the limit isn't the only goal. A larger window, such as the 1M tokens that most Claude models offer, does let the model handle longer and more complex prompts, but additional context isn't automatically better. Curating what goes into a Claude API request matters as much as the space available, so check whether your builder selects the material a task needs or appends everything it has.